**How do I actually receive the media from Zoom RTMS in code, and what's in the payload for each type?**

You register handlers with `RTMSManager.on(event, callback)`, as the RTMS media-types reference of the Zoom plugin for Claude (anthropics/knowledge-work-plugins) shows. The `audio`, `video` and `sharescreen` callbacks receive `{ buffer, userName, timestamp }`. The `transcript` callback receives `{ text, userName, timestamp }` instead.

```javascript
RTMSManager.on('video', ({ buffer, userName, timestamp }) => {
  videoDecoder.decode(buffer);
});

RTMSManager.on('transcript', ({ text, userName, timestamp }) => {
  saveTranscript(userName, text);
});
```

What `buffer` holds depends on the event. For audio it contains PCM 16-bit samples. For video it contains H.264 NAL units, which you can decode with FFmpeg, save or stream. For screen share it is a JPG/PNG image or an H.264 frame.